# How Claude on iOS Connects to System Apps

On an iOS device, the Claude app can reach beyond the chat window and work with the apps already installed. The supported system apps are Messages, Mail, Calendar, Maps, Reminders and Location Services, and compatible third-party apps work as well. From a single conversation, Claude can draft a text, an email or a calendar event, find a place, or manage reminders.

**Availability.** Every Claude plan includes the integration, with two exceptions. Health features, which read data from Apple Health, are in beta, need a Pro, Max or Ultra plan, and are offered in the US only. The location tool is currently unavailable to members of Team or Enterprise plans.

**How an action begins.** Claude suggests an integration automatically when it determines that one would help, such as messaging, the calendar or reminders. The suggestion appears in the conversation as a card or prompt, and the person reviews it and takes the action from there. A request like "Help me write a text to my team about tomorrow's meeting" leads to a message card with a preview of the draft.

**A boundary to know.** Contacts are not among the things Claude can reach. It has no direct access to the contacts on the device, even though it can draft messages and emails meant for those people.

**What stays on record.** Claude performs these actions by using tools. Whenever it uses one to act in an app such as Calendar, Reminders or Maps, that use is preserved in the conversation history, just as the use of any other tool would be.